Lars, a statistician writing a methods paragraph, needs to state which model his group's cross-technology pipeline trained, and one of his datasets has no within-technology batch column. The `integrate_cross_system` function in the scvi-tools skill's sysVI reference (bio-research plugin, anthropics/knowledge-work-plugins) trains `scvi.model.SCVI`, not a SysVI class, despite the reference's title. The system enters as a categorical covariate, and the within-system `batch_key` is used only if that column exists in `adata.obs`; otherwise `None` is passed.

```python
scvi.model.SCVI.setup_anndata(
    adata,
    layer="counts",
    batch_key=batch_key if batch_key in adata.obs else None,
    categorical_covariate_keys=[system_key]
)

model = scvi.model.SCVI(adata, n_latent=n_latent, n_layers=2)
model.train(max_epochs=300, early_stopping=True)
```

Lars can report an scVI model with `n_layers=2`, trained for at most 300 epochs with early stopping turned on. The reference notes elsewhere that sysVI may be accessed differently depending on the scvi-tools version.